**Giving Claude an API key for a remote MCP server**

Some remote MCP servers authenticate with one unchanging credential instead of OAuth, and they expect it with each call. Claude handles this through a request header on the custom connector, a feature of the Free, Pro, Max, Ultra, Team, and Enterprise plans. If your **Add custom connector** dialog has a **Request headers** area, the order is: open the area, choose the name, enter the value in the exact form your server wants, mark it **Required** or leave it optional, then click **Add**. Claude keeps the value and includes it in all requests to the server.